**429 `rate_limit_error` and `Retry-After` for routine fires**

`rate_limit_error` with HTTP status 429 is the response of the experimental Claude Code routine fire endpoint once an hourly fire limit has been reached. The limit can be the routine's (30 fires per hour) or the account's (100 API fires per hour across all routines). The response includes a `Retry-After` header that indicates when the window resets. A routine is a saved configuration on Claude Code on the web, and firing it starts a new run.